The `breakdown-diagnosis` skill in Claude for Manufacturing tells Claude to begin every diagnosis with a fixed line: "Follow your plant's lockout procedure before anyone works on this machine. This is not a safety assessment." The line appears whether or not the skill's safety flag is set, so a flag value of false never removes it. No step that sends anyone to the machine may be placed above it.